**A 400 error from introducing tool results with text**

Opening a reply to Claude's tool call with a phrase like "Here are the results:" makes the Claude API return a 400 error. This message shows the mistake:

```json
{
  "role": "user",
  "content": [
    { "type": "text", "text": "Here are the results:" },
    { "type": "tool_result", "tool_use_id": "toolu_01" }
  ]
}
```

Moving the text behind the last result corrects it, as long as every tool in the assistant turn was a client tool. The content array must begin with its `tool_result` blocks.